A freight tracking service calls Claude from a Java 8 application. The team now wants Claude to use tools from a local Model Context Protocol (MCP) server without writing conversion code, and they assume their current dependency and runtime are enough.

Both need a change. Anthropic's client-side MCP helpers for Java, which convert between MCP types and Claude API types, live in the separate `anthropic-java-mcp` artifact. It is added alongside the base `anthropic-java` dependency, shown here in Gradle:

```kotlin
implementation("com.anthropic:anthropic-java:3.27.0")
implementation("com.anthropic:anthropic-java-mcp:3.27.0")
```

In Maven, the same two artifacts use the group ID `com.anthropic` and version `3.27.0`.

The runtime matters because the requirements differ: the base SDK supports Java 8, but `anthropic-java-mcp` requires Java 17 or later. The team has to move the service to at least Java 17 before using the helpers.